Two Anthropic SDK clients can hold the same customer token, run beside the same `ANTHROPIC_API_KEY`, and still put different credentials on their Claude API requests. The difference is how each one got the token, which is an OAuth access token issued through Linked billing in the Claude Platform OAuth beta. One that was given the token at build time transmits the token and nothing else. One that picked it up from the environment transmits the key instead, and the variable involved in that case is `ANTHROPIC_AUTH_TOKEN`.